A linked workspace under Enterprise Frontier Safeguards (EFS) on Claude Platform is a workspace dedicated to one customer, and it is where that customer's requests go once test requests have verified the setup. Every one of those requests includes the customer's user profile ID. Routing deserves care, because an unlinked workspace would also take the requests and apply its own key, bucket, and retention settings.